The `cold-start-interview` skill in Anthropic's `ai-governance-legal` plugin asks the team for seed documents, meaning the existing company papers from which it learns the team's practice. The list has four entries: the AI or acceptable use policy, supplied as a URL or a file; a prior impact assessment; key vendor AI agreements; and a model inventory or allowlist/blocklist, if these exist. The skill instructs Claude to read all of the documents that are provided.